**I'd assumed handing my browser driver to the tool runner was all the lifecycle code I needed. Where does the browser get closed?**

In Anthropic's examples for the SDK browser toolset (beta in Python and TypeScript), the calling code arranges cleanup around the run. `MyBrowser` below is a custom subclass of `BetaAbstractBrowserToolset20260801`, `backend` is your automation wrapper, and the policy is your URL check. Python uses the driver as a context manager and runs the agent inside the block:

```python
with MyBrowser(backend, url_policy=url_policy) as browser:
    ...  # create the tool runner and iterate it here
```

TypeScript builds the driver first, then closes it in a `finally` clause:

```typescript
const browser = new MyBrowser(backend, { urlPolicy });
try {
  // create the tool runner and iterate it here
} finally {
  await browser.close();
}
```

The same two patterns wrap a hand-written loop that skips the tool runner.